**I found `state.json` under `~/.claude/jobs/`. Can I have my Claude Code background session write its progress notes in there?**

Don't. The files in `~/.claude/jobs/<id>/` aren't a stable interface, and whatever a session or another program writes to `state`, `detail`, `tempo` or `needs` gets overwritten at the next update.

Ask the session to keep its own file instead, for example under `$CLAUDE_JOB_DIR/tmp`. `CLAUDE_JOB_DIR` is an environment variable that points each background session to its `~/.claude/jobs/<id>` directory. For reading official session state, use `claude agents --json`, the supported route for agent view (research preview), and leave `state.json` alone.